**I sometimes patch the worksheet XML by hand instead of going through openpyxl. Anything to do before running the xlsx skill's `recalc.py`?**

Yes. Anthropic's xlsx skill, in the anthropics/skills GitHub repository, says that after editing sheet XML you should delete the `<v>` element of each formula you changed. The reason it gives is that "a mistake that keeps its value is listed, not reported." If a faulty formula still carries its old value, the recalculation script `recalc.py` puts it on a list instead of reporting it as an error. The instruction applies to each changed formula, and it comes up when the XML has been edited directly.